Some Claude API keys are not scoped to one workspace. With such a key, a TypeScript client states the workspace itself by sending its id, written like `wrkspc_...`, in a header. The setting is made when the client is constructed, inside the `defaultHeaders` object, and the header's name is `anthropic-workspace-id`.

```typescript
// key not scoped to one workspace
const client = new Anthropic({ defaultHeaders: { "anthropic-workspace-id": "wrkspc_..." } });
```